**Compliance API, remote session messages: default sort order and page size?**

Oldest first, 100 messages per page. Add `order=desc` to get the newest messages first, and raise `limit` up to its maximum of 1,000. Paging works like the remote session list endpoint, with the `page` parameter and the `next_page` response field; continue until `next_page` is `null`. The endpoint is for Claude Enterprise organizations using a Compliance Access Key. This request asks for the largest page, newest first:

```bash
curl --fail-with-body -sS -G \
  "https://api.anthropic.com/v1/compliance/apps/sessions/remote/cse_01WpQrStUvXyZaBcDeFgHjK6/messages" \
  -H "x-api-key: $ANTHROPIC_COMPLIANCE_ACCESS_KEY" \
  -H "anthropic-version: 2026-10-21" \
  --data-urlencode "order=desc" \
  --data-urlencode "limit=1000"
```